**Fast all morning, slower after a break**

Sofia built a helper for a bike shop that sends Claude the same long repair manual with each mechanic's question. While questions arrive every couple of minutes, responses are quick. After a half-hour lull, the next one seems to start from scratch.

That pattern matches the lifetime rules of prompt caching, the Claude API feature that saves Claude's preprocessing of an input for reuse. By default, cached content lives for 5 minutes. Each reuse refreshes that timer at no extra cost, so a question every two minutes keeps the manual cached all morning. A gap longer than 5 minutes outlasts the default lifetime, and the saved work is no longer there to read.

If long lulls are common, Sofia can optionally extend the lifetime to 1 hour, which carries a higher cache-write price.